A supply chain planner sees the company's developers using AI every day and wonders whether it will ever reach her part of the business. Anthropic addressed this in "How enterprises are building AI agents in 2026," published December 9, 2025. It stated that coding had been the proving ground for AI agents but was "just the beginning." Anthropic named research, customer service, financial planning and supply chain operations as areas agents are expanding into. It also forecast that organizations building expertise now will capture disproportionate value as the technology matures. The planner's field is on that list, though the claim about future value is Anthropic's prediction and not a survey result.